**We've tuned Claude API latency before and always just wrote "make it faster" as the goal. For a proper search across many changes on our eval, how specific should the goal be?**

Specific enough to name a wait and a percentile. That is the first decision rule of a measured latency search: which wait is being optimized, and at what percentile. If you also watch a second wait and have a limit on it, the limit belongs in the same rule, and it is held to the same test as the quality bar. Where you have a target, spell out what "meets the target" means. One workable definition is that the point estimate is under the target in every pass, a pass being one interleaved run of configurations over the same tasks.